After a successful (200) call to the beta Claude Messages API, a client finds the reply under `content` and the reason generation ended under `stop_reason`, which reads `"end_turn"` in Anthropic's sample response. That sample also shows `model`, `usage`, `container`, `context_management`, `incomplete_content` and `input_transformations`, while `stop_sequence`, `stop_details` and `diagnostics` are present as `null`. An `id` with the `msg_` prefix, `"role": "assistant"` and `"type": "message"` mark the whole object as a message.